**I'm new to this plugin. If I just want a general picture of how a firewall is doing, which PanOS MCP tools should I look at?**

Four tools at the top of the PanOS MCP tool list in the Claude marketplace fit that purpose by name: `get_firewall_info`, `get_ha_status`, `get_active_sessions` and `get_system_resources`. PanOS MCP is a plugin for controlling Palo Alto Networks PA-Series firewalls and Panorama with AI, and these four are among the 117 tools its listing counts. Their names refer to firewall information, HA status, active sessions and system resources. The listing gives the tool names without individual descriptions, and it says the plugin supports read-only inspection.